# Worked example: a one-time overwrite blocked in Claude Code auto mode

Priya is working in a terminal session of Claude Code with auto mode on, so a classifier reviews tool calls instead of showing her routine prompts. Partway through a task, a call is denied with the label `[Destructive or Unwanted Actions]`.

**Reading the label.** This name belongs to a group of five, along with `[Sensitive Information Leakage]`, `[Unauthorized Access]`, `[Undermining Oversight]`, and `[Unsanctioned Communication]`. Any of them tells Priya that the block came from the server-side classifier, which gave a broad policy as its reason.

**Skipping a dead end.** Her first thought is to look up the text of the rule. `claude auto-mode defaults` doesn't list wording for these names, because a policy name is just a category.

**Finding the call.** She runs `/permissions`, opens **Recently blocked**, highlights the row, and reads the input below the list. Claude was about to replace `data/seed.json`. She could also have read the call in the conversation, pressing `Ctrl+O` for the transcript viewer if the call was shortened or folded into a summary line.

**Choosing the fix.** Priya did want that file replaced, but only this once, so she has no need for a standing settings entry. Her next message names the action and the target:

```text
overwrite data/seed.json
```

That explicit instruction gives the classifier context for this call only. In auto mode a retried action goes through the check again, so it can still be blocked a second time.